**`exec: node: not found` in WSL**

*Installed Claude Code with npm in WSL. Typing `claude` gives `exec: node: not found`. Node is on my machine, I use it on Windows every day. What gives?*

That Windows copy is probably the cause: your WSL environment is likely using the Windows installation of Node.js. Check where the tools come from:

```bash
which npm
which node
```

A path beginning with `/mnt/c/` is a Windows binary. Linux paths begin with `/usr/`. If you see the Windows ones, install Node inside WSL, either through your Linux distribution's package manager or through `nvm`, a Node version manager. This error concerns Claude Code installed with `npm install -g` inside WSL, not installs made with the native installer.